The 10x Genomics integration for Claude, a desktop extension in the Claude Desktop App, is intended for four groups. Computational biologists use it to streamline cloud-based analysis of single cell genomics data. Bioinformaticians get efficient batch processing for multiple samples. Research scientists who generate single cell data in the lab get an intuitive interface for running standard pipelines. Core facility managers, who process samples for multiple research groups, use it to manage numerous analyses.